**Shop plugin for Claude: which tools cover carts and checkout?**

Seven tools in the Shop plugin for Claude, a product-search and shopping plugin on the Claude marketplace, are named for carts or checkout. Four are checkout tools and three are cart tools.

Checkout tools:
- `create_checkout`
- `get_checkout`
- `update_checkout`
- `complete_checkout`

Cart tools:
- `create_cart`
- `get_cart`
- `update_cart`

Both groups have a create, a get and an update tool. Only the checkout group has a fourth tool with "complete" in its name, which is `complete_checkout`.